A known association with the study intervention, evidence suggesting a causal link (termed a reasonable possibility), or a temporal relationship is each enough to label an adverse event "Related". The opposite label, "Not Related", applies where causation by administering the intervention is not reasonably possible, where event onset has no temporal relationship to it, or where another etiology has been established. These two definitions form the binary example scale in the NIH/FDA clinical trial protocol template supplied with the clinical-trial-protocol skill in Anthropic's anthropics/healthcare repository.